**In our agent's handler for Claude API tool calls, every exception gets caught and turned into the string "error". It keeps the process alive, so isn't that graceful enough?**

Catching the exception is half the job. The other half is telling Claude what went wrong: when a tool fails, return an informative error message so that Claude can adapt its approach. The bare word "error" says nothing about whether the input was wrong, the record was missing or the service was down.

Suppose a `search_database` tool receives a table name that doesn't exist. These two replies give Claude very different material:

```text
error
```

```text
Table "custmers" not found. Available tables: customers, orders, invoices.
```

The second names the cause and shows valid values, which gives Claude what it needs to correct the call or choose another route.